**Runbook: the `ant` CLI is on a machine with no browser**

*Situation.* You are logged in to a remote server where the `ant` CLI is installed and authenticated. You want to watch a Claude Managed Agents session from your laptop, so you run this on the server:

```bash
ant beta:sessions connect sesn_011CZkZAtmR3yMPDzynEDxu7 --web --no-browser
```

A URL is printed, but your laptop's browser can't load it.

*Cause.* With `--web`, the CLI hosts the Claude Console's session viewer on a local server bound to `127.0.0.1`, and that server refuses connections from other machines. `--no-browser` only skips launching a browser. The page that the server delivers talks solely to the local `ant` process, which makes the API requests itself, so your credentials stay inside the CLI.

*Fix.* Press Ctrl+C to stop the server, which otherwise keeps running, and drop `--web` to get the terminal view:

```bash
ant beta:sessions connect sesn_011CZkZAtmR3yMPDzynEDxu7
```

This form needs an interactive terminal. If the work on that server is scripted, switch to `ant beta:sessions:events stream` and `ant beta:sessions:events send`.

*If the machine does have a browser.* Work through these steps in order on that same machine when the viewer fails to open:

1. Paste the printed URL into the address bar no more than 2 minutes after it was printed.
2. If that fails or the time has passed, press Ctrl+C, rerun with `--no-browser`, and paste the fresh URL.
3. If the fresh URL fails as well, press Ctrl+C and use the terminal view.